At an architecture firm on Claude Enterprise, a developer has finished a small program that should fetch the firm's Claude chats and files each night. The Primary Owner has already switched the capability on, yet the program has no credential to connect with. The operations director, who holds the Owner role, offers to get one.

What the program needs is a Compliance API key. The Claude Compliance API lets an organization pull activity feed events, chat data, and file content by code. To make a key, the director goes to Organization settings > API, the same page where the API is enabled, and clicks "+Create key" under Keys. A key created by an Owner is limited to that Owner's own organization. Keys covering every linked organization come from a parent Owner at admin.claude.com > API keys, when the parent is enrolled in Centralized Management.